If Claude's first pass at extracting a brand's look misses the mark, the thing to try is uploading more assets or different ones. A color palette on its own conveys less of a brand's feel than finished work such as a landing page or a marketing site. Providing real examples alongside specs is therefore the recommended approach when building a design system in Claude, the beta feature on Pro, Max, Team, and Enterprise plans.